Siobhan, a student contributor, typed the full path from her laptop's home folder into her Claude Code plugin's server configuration. A teammate pointed out that his machine has no such folder.

The plugin-structure skill, in the plugin-dev plugin of Anthropic's anthropics/claude-plugins-official repository, covers portable path references with the `${CLAUDE_PLUGIN_ROOT}` variable, and its advanced example puts the variable to use. In the sample plugin enterprise-devops, the MCP server code is bundled in a `servers/` directory, and `.mcp.json` reaches each script through the variable:

```json
"args": ["${CLAUDE_PLUGIN_ROOT}/servers/kubernetes-mcp/index.js"]
```

The other two servers follow the same form, with `${CLAUDE_PLUGIN_ROOT}/servers/terraform-mcp/main.py` and `${CLAUDE_PLUGIN_ROOT}/servers/github-actions-mcp/server.js`. Siobhan can replace her home-folder prefix with the variable and keep the part of the path that lies inside the plugin.